The term progressive disclosure names the guiding rule for input-token cost on the Claude API: put into the request what the task requires, and let the model fetch the rest. Moving a large reference document behind a tool or skill applies the rule, because the model then retrieves sections on demand. Each technique built on it has conditions under which it should be skipped. The document stays in the prompt, for instance, when most calls consult most of it anyway, since a document in the cached prefix is cheap.